# Troubleshooting: a field is missing from a Compliance API activity

Records returned by `GET /v1/compliance/activities` can lack a field for several different reasons. Find the symptom below.

**`domain_claim_initiated` has no claim ID.** This is expected. The activity records that a domain capture claim was initiated over personal accounts on verified domains, and its schema has only `type`, `actor`, `id`, `created_at`, `organization_id` and `organization_uuid`. `domain_claim_id` is not among them.

**An environment record lacks script or count fields.** In an `anthropic_cloud` config (the summary of an environment hosted by Anthropic), four fields may be absent when the activity was recorded before they were introduced: `init_script_sha256`, `init_script_size_bytes`, `num_environment_variables` and `num_packages`. Read the absence as unknown and do not substitute zero.

**`num_allowed_hosts` is unset.** The cause here is the networking mode. The field counts the hosts on the environment's allowlist, and it is left unset when the mode carries no allowlist. Look at `networking_type` on the same config.

**Variable names or package lists cannot be found.** They are never recorded. The `anthropic_cloud` config gives `num_environment_variables`, the number of variables set, without names or values. It gives `num_packages`, the number of distinct package specs to install across every package manager, without the specs.

**`workspace_id` is unset on a token event.** The activities `environment_token_minted` and `environment_token_revoked` concern environment access tokens, which the Claude Console calls environment keys. Their optional `workspace_id` holds the tagged ID of the workspace given when the token was generated or revoked. When no workspace was given, the field is unset, and that means the organization's default workspace, if there is one.